Sending a POST request to an API and writing a file are both actions, not pieces of context to read. A Model Context Protocol (MCP) server that lets a language model carry out operations like these does so through functions under the model's control. The 2026-07-28 MCP specification cites API POST requests and file writing as its illustrations of the server primitive named Tools.